**Reference card: from `auth` fields to JWT claims in a Claude Tag `oauth2_jwt_bearer` credential**

Services that follow RFC 7523 give out access tokens in exchange for a signed JSON Web Token (JWT). A Claude Tag Bundle can hold a credential of type `oauth2_jwt_bearer` for such a service. Claude Tag signs the JWT with RS256, trades it for an access token, and puts that token in the `Authorization` header of Claude's request. The Claude Tag API that manages the credential is a beta limited to Claude Enterprise organizations.

Four fields of `auth` become claims:

| Claim | Field in `auth` | Needed? |
| --- | --- | --- |
| `iss` | `issuer` | Required |
| `aud` | `audience` | Required |
| `sub` | `subject` | Optional |
| `scope` | `scope` | Optional |

Three more fields control the signing and the exchange. `private_key` is required and secret, and holds an RSA private key in PEM format without encryption. `token_endpoint` is required and is the HTTPS URL that accepts the JWT; an IP address, username, query, or fragment in it is not allowed. `jwt_lifetime_seconds` is an optional integer for how long the JWT stays valid, 300 when omitted.

The `scope` row needs care. The value travels inside the JWT and nowhere else, so a service that doesn't read it there can issue a token with broader or narrower access than requested.

Later edits work field by field for this type, as they do for `gcp_service_account_key`. An update changes just the `auth` fields it contains, and `null` resets an optional one such as `subject`. For `bearer` and `basic`, by contrast, the `auth` sent replaces the entire object. Changing any setting in `auth` also means resending the secret, which here is `private_key`.